**I'm new here and was told to "get set up for Claude on Bedrock." What exactly do I ask our AWS admin for?**

If you're signing in to use Claude in Amazon Bedrock through IAM Identity Center, AWS's service for signing in, request these four details:

1. The AWS account you should use.
2. The name of the role, which is the set of permissions you'll sign in as.
3. The IAM Identity Center start URL, the web address where you sign in.
4. The AWS Region that hosts IAM Identity Center. A Region is one of the places where AWS runs its services.

You'll use all four when you run `aws configure sso` in the AWS CLI: you type the start URL and Region, then pick the account and role from lists.